An organization's compliance settings arrive in the Anthropic Rust SDK as a `BetaComplianceSettings` value, whether the call reads them or changes them. The path is `/v1/organizations/compliance_settings` in both cases, with no ID in it. A change goes out as `POST` through `update`, which takes `ComplianceSettingUpdateParams`; a read goes out as `GET` through `retrieve`, which takes `ComplianceSettingRetrieveParams`. These beta methods sit on `client.beta().organization().compliance_settings()`.

```rust
// update_params: ComplianceSettingUpdateParams -> BetaComplianceSettings
client.beta().organization().compliance_settings().update(update_params).await
```